# Code Review: An Update That Drops Existing Tools

**Context:** A Python SDK change for Claude Managed Agents (beta). The session was created with the agent toolset, and the author wants to add Linear.

```python
client.beta.sessions.update(
    session.id,
    agent={
        "tools": [
            {"type": "mcp_toolset", "mcp_server_name": "linear"},
        ],
        "mcp_servers": [
            {"type": "url", "name": "linear", "url": "https://mcp.linear.app/sse"}
        ],
    },
)
```

**Blocking: `tools` is replaced, not merged.** The array you provide becomes the whole value, so this call removes `agent_toolset_20260401` from the session. `mcp_servers` behaves the same way. List everything that should remain:

```python
client.beta.sessions.update(
    session.id,
    agent={
        "tools": [
            {"type": "agent_toolset_20260401"},
            {"type": "mcp_toolset", "mcp_server_name": "linear"},
        ],
        "mcp_servers": [
            {"type": "url", "name": "linear", "url": "https://mcp.linear.app/sse"}
        ],
    },
)
```

Where the current entries aren't known in advance, `GET` the session first, modify the array, and `POST` the result back.

**Correct as written:** `mcp_server_name` in the toolset entry matches the server's `name`, both `linear`.

**Please fix the PR description.** It says that the agent now has Linear. Only this session does. Mid-session updates to `agent.tools` and `agent.mcp_servers` need no new agent version, and they do not carry over to the underlying agent.

**For the follow-up on web access:** the same update route handles permission policies and domain filters. New `allowed_domains` or `blocked_domains` values govern the rest of the session from that point, and since they are per-tool settings, the replacement rule for `tools` applies to them too.